Rafael wants an experimental environment that only his own account can see, so colleagues do not pick it up by mistake. He has been prefixing names with "do-not-use" as a warning.

The beta Claude API controls visibility with the optional `scope` parameter of `POST /v1/environments`. The value `"organization"` makes the environment visible to all accounts, and `"account"` limits it to the owning account. When `scope` is omitted, the default depends on the organization type.

One exception decides Rafael's case: API organizations support only `"organization"`, and a request with `"account"` is rejected. If his company is an API organization, the environment will be visible to all accounts, and this is the value he can send:

```json
{"name": "rafael-experiment", "scope": "organization"}
```

Outside API organizations, `"account"` is the value that expresses owner-only visibility.